A graduate student uses Claude Code in VS Code for several thesis experiments. Her session list has filled with conversations she has not touched in weeks, and finding today's work takes a lot of scrolling.

The Claude Code VS Code extension offers two ways to tidy that list. Version 2.1.265, released September 8, 2026, added automatic archiving of sessions that stay inactive for a set period. The period is controlled by the "Archive inactive sessions" setting, whose default is 14 days. For a session she wants out of the way immediately, version 2.1.261 (September 4, 2026) had already added "Archive session" to the session list's right-click menu, and it gave Unarchive its own icon. She can let the setting handle old sessions and right-click the ones she finishes today.